**dot. plugin for Claude: which tools does it include?**

There are three, as shown on the dot. listing in the Claude marketplace: `create_review_link`, `list_projects` and `get_feedback`. dot. is a feedback plugin, and the tools match the three things you can ask Claude to do with it. Claude can create a shareable review link on which anyone can leave pinned comments, it can list your projects, and it can check the feedback you have received. You make these requests in ordinary language, for example by saying "add dot. feedback to my artifact" to get a link. According to the listing, checking feedback and listing projects both happen without leaving the conversation with Claude.